Unsent messages disappear twice when Claude Desktop is taken off the Enterprise Admin Console for an outage: once on leaving it and once on coming back. Ask users to copy drafts somewhere outside the app ahead of each restart, and warn them that the built-in browser may lose website sign-ins, addresses, and saved tabs both times. Devices that joined the console through their user's sign-in can't be taken off this way and continue waiting. Only a device whose profile has the console's address in `bootstrapUrl` responds to setting `bootstrapEnabled` to `false`.